An on-call engineer is about to restart a flaky service and knows that one alert will page the whole team while it comes back up. She wants that single alert quiet and everything else left alone.

The Datadog endpoint reference in the `datadog-api` skill, part of Anthropic's claude-tag-plugins repository, points her to scheduled downtime, which suppresses monitor notifications. The v1 `/api/v1/downtime` endpoints are deprecated, so she uses v2 at `/api/v2/downtime`. A v2 downtime is also the documented way to mute one monitor. She sets `monitor_identifier` to that monitor's ID:

```json
"monitor_identifier": {"monitor_id": <id>}
```

The older `POST /api/v1/monitor/{id}/mute` call still responds, but the skill's reference marks it as legacy and removed from the API reference, and it recommends the v2 downtime instead.